**Q: We give Claude Code's self-hosted Agent Proxy a cloud identity and a secrets file. Could those credentials end up at Anthropic?**

The proxy doesn't send Anthropic the credentials of its own cloud identity. It also doesn't send a secret from the secrets file, or a Google Cloud ID token that it creates, when the entry's `allowed_hosts` includes no Anthropic host.

An exception comes through responses. If a service repeats one of these credentials in a response to the session, or a call that uses the proxy's cloud identity returns one, the session reads it. What the session reads can reach Anthropic, such as in its transcript of what Claude reads and writes.